Chamelio's listing on the Claude marketplace offers example prompts for its connector. One asks Claude to "find our MSA with Acme and summarize the key terms", where MSA means a master services agreement and Acme is a sample company. Another is "which NDA requests are still waiting on legal review?", with NDA meaning non-disclosure agreement. The third is "start a new NDA request for Anthropic".